A chemist drafting a drug discovery proposal is torn. His cautious plan cannot really fail, while his bold plan works only if three unproven steps all succeed. He asks how much uncertainty a good project should carry.

The scientific-problem-selection skill, found in the Bio-Research plugin of Anthropic's knowledge-work-plugins GitHub repository, addresses this as the "Risk Paradox". Its advice is "Don't avoid risk—befriend it", because no risk means incremental work. That counts against the cautious plan. The skill also sets a limit: a project that needs multiple miracles should be avoided or refined, which applies to the bold plan. The balance it asks for is risk that is understood, quantified and manageable. The chemist can work toward that balance with Skill 2, Risk Assessment, which identifies and manages project risks and produces a Risk Assessment Matrix.